A hobby publisher is preparing tests for a tool that rewrites board-game rulebooks in plain language using the Claude API. The cases run from a two-page card game to a sprawling strategy title with dozens of scenarios, and the developer has copied the token settings from an older chat project.

Before running this eval (a scored test set), the developer makes two comparisons. Take the longest prompt in the set and the longest answer that could plausibly be correct, then check both against the configured context window and `max_tokens`. If they fit, no case will be clipped by a limit.

The check matters because truncation is easy to misread. A rewrite that ends before the final scenarios can look as though the model chose to stop there. Any cutoff that does occur has to surface as `status: truncated`, not as a wrong answer.